Sending the `anthropic-workspace-id` header from a C# application that calls the Claude API with an API key is done in code, through `ExtraHeaders`. The example adds it on a copy of the client made by `WithOptions`. One setting that looks like a shortcut doesn't work for API key authentication in the Claude C# SDK: no header is sent as a result of setting `ANTHROPIC_WORKSPACE_ID`.

```csharp
var otherWorkspace = client.WithOptions(options => options with
{
    ExtraHeaders = new Dictionary<string, string> { ["anthropic-workspace-id"] = "wrkspc_other" },
});
```